# Exercise: find what breaks on Claude Haiku 5.5

A recipe assistant was built on Claude Haiku 4.5. Read its behavior below and name every item that conflicts with a breaking change in Claude Haiku 5.5.

- A. It sets `temperature` and `top_p` to vary its suggestions.
- B. It ends `messages` with an assistant turn containing the opening words of the reply.
- C. It sets `budget_tokens` for meal-planning requests.
- D. It sends thinking blocks back, and shortens old user messages before each call.
- E. A nightly job replays saved chats through an unlinked second account.

## Answers

**A breaks.** Sampling parameters can return an error on Claude Haiku 5.5. Omit `temperature` and `top_p`, and `top_k` too if it appears anywhere.

**B breaks.** This is assistant message prefill, which returns an error. The last item in `messages` must be a user turn.

**C breaks.** `budget_tokens` configures manual extended thinking, which Claude Haiku 5.5 refuses with an error. Replace it with adaptive thinking, under which the model determines when to think and how much.

**D breaks.** Shortening an old message changes an earlier turn, and that invalidates the thinking blocks. An application that returns thinking blocks keeps the conversation append-only.

**E needs fixing but is classed as a changed behavior, not a breaking one.** Thinking blocks from Claude Haiku 5.5 are usable only in the producing account or an account linked to it. Route each saved chat through the account that created it.

## Bonus question

A through D cover four of the five breaking changes. Which is missing? The `computer_20250124` tool, which returns an error on Claude Haiku 5.5. The recipe assistant doesn't use it.